The in-house lawyer at a company that sells only to American businesses has been told more than once that European privacy law is something to worry about. When setup asks which regulations apply, he is tempted to list it just in case.

The cold-start-interview skill in the privacy-legal plugin, from Anthropic's claude-for-legal repository, names this as a failure mode and tells Claude not to assume GDPR applies. The skill observes that lots of US-only B2B companies are told they "should probably care about GDPR". Claude is to ask a factual question instead: does the company actually have EU data subjects, meaning people in the EU whose data it handles?

The answer feeds the regulatory footprint in the practice profile, whose template says to "only list what applies".